**Shell state can shift during an approval**

The shell that a reviewer has in mind when a command comes up for approval may differ from the shell at the time the approval is sent. Claude Managed Agents (beta) sessions behave this way when async tools are on, because the agent's remaining work continues while one call is pending. Any client that confirms shell commands, meaning `bash` calls whose `evaluated_permission` is `ask`, should expect state changes during the wait.